SEP-2243 (created 2026-02-04) defines no header size limit for MCP's Streamable HTTP transport, but it lets implementations set their own. Servers, intermediaries and clients MAY independently impose limits on individual header size, total MCP header size or the number of custom headers, as appropriate for their deployment environment. Servers SHOULD document any limits they impose. These statements come from the Final SEP, a historical record of the accepted design, and the current MCP specification should be consulted for authoritative requirements.